**Knowing when a task is done or waiting on you**

You can learn that a task is complete, or that Claude is waiting for your input, without watching the session: a notification arrives on your phone in both cases. These alerts are part of Claude Cowork, available on paid plans. Cloud sessions in Cowork keep running in the background on Anthropic's servers, even after you close your laptop.